A national statistics office has no revenue figure or owner, so its developer is unsure how to fill in Anthropic's application from a survey-coding vendor's link, for zero data retention or Enterprise Frontier Safeguards (EFS, in beta).

Public bodies and universities supply different details:

| Type | Add | May skip |
| --- | --- | --- |
| Public body | Government web page naming it | Finance figure, majority owner, registration details |
| Private university | Accreditation ID | Registration number |
| Public university | Accreditation ID, government web page naming it | Finance figure, majority owner, registration number |

Registration details are still required from a separate legal entity, or from a government-owned or controlled lab, enterprise or fund. If Anthropic's Verification Portal asks the agency for a business check, the developer should ask the account team or Anthropic support before starting it.